On a phone in particular, a large 3D design made with Claude may be slow or may not open at all. People who prefer another language can chat with Claude in it, although the buttons and menus they see remain in English. These two limitations apply to Claude 3D Builds, which Pro, Max, and Ultra subscribers can use in beta.